**Why did my 1M-context Claude Code session compact so early?**

*I chose a model with a 1 million token window precisely so nothing would be summarized until I got near a million. It compacted when I wasn't even halfway. Is that a bug?*

The assumption is what's off: a 1 million token context window doesn't mean Claude Code waits until 1M to compact. On such a model, a session can compact well short of that, near 400K tokens. Compaction replaces the conversation history with a structured summary, and the point where the automatic pass runs depends on your model and configuration. The `/autocompact` command, given a token count such as `/autocompact 500k`, sets how full the window gets before that pass runs.